**The skill-creator skill**

The skill-creator skill is what Claude loads to follow best practices for structure when it builds a skill through conversation. Opening the steps Claude took shows it being loaded. Claude then creates a SKILL.md file (the instruction file every skill needs), organizes the materials you provided, generates code for operations that need to happen consistently, and packages everything into a skill file.